A developer who wants to read the repricing math opens the skill folder and needs to know which file runs the job and which holds the logic. The tres-asc845-swap-reprice-skill in the TRES Finance plugin for Claude Code has two scripts.

`scripts/orchestrate_reprice.py` is the primary entry point. It parses the MCP JSON, filters it, prints a preview, and writes the plan and the mutations:

```bash
python3 orchestrate_reprice.py \
  --input /path/to/swap_reprice_input.json \
  --account-name "Swaps Clearing Account" \
  --output /path/to/reprice_plan.json \
  --mutations-output /path/to/reprice_mutations.json
```

`scripts/reprice_swaps.py` is the core ASC 845 repricing engine, so it is the file the developer should read for the math. The orchestrator imports it, and it can also be used standalone for lower-level repricing without orchestration.